An engineer runs a Claude-powered agent that upgrades dependencies across her company's repositories. To test it she reads the logs and decides whether each run seemed successful, which is slow and says little about the repository itself.

For a coding or tool-using agent that acts on an environment, the primary eval grader is a programmatic check of the end state, meaning code that inspects what the agent left behind. Each case runs in a disposable workspace, such as a throwaway checkout or container. The grader then checks that the hidden tests pass, the diff applies cleanly and touches only the intended files, and the linter and typechecker are clean. It also confirms that expected files, rows or API side effects exist, that nothing off-limits was touched, and that the agent stayed within its step budget.